# How to regenerate an organization webhook signing secret with curl

These steps replace the secret that the Claude API uses to sign deliveries for one organization webhook endpoint. The feature is in beta, Anthropic has to have turned it on for your organization, and it is unavailable to organizations with HIPAA readiness enabled.

1. **Set the endpoint ID.** Put the ID of the webhook endpoint in the shell variable `WEBHOOK_ENDPOINT_ID`. It fills the call's only path parameter, `webhook_endpoint_id`, a string of at most 2048 characters in length.

2. **Get ready to save the output.** The new secret is shown in this one response and in no other, so decide where it goes before you run the command. The old secret stops working immediately.

3. **Send the request.** It is a POST without a body, and the example sets `Content-Length: 0` to match.

```bash
curl https://api.anthropic.com/v1/organizations/webhooks/$WEBHOOK_ENDPOINT_ID/regenerate_signing_secret \
    -X POST \
    -H 'Content-Length: 0' \
    -H 'anthropic-version: 2026-10-21' \
    -H 'anthropic-beta: webhooks-2026-10-07' \
    -H "Authorization: Bearer $ANTHROPIC_API_KEY"
```

   Of the two Anthropic headers, `anthropic-version` is an optional string. The `anthropic-beta` header is an array of beta values, and `webhooks-2026-10-07` has to be among them on every request.

4. **Read the secret.** A 200 response holds a `BetaOrganizationWebhookEndpointSigningSecret` object shaped like `{"signing_secret": "signing_secret"}`. Copy the string in `signing_secret` and store it. Every delivery from now on is signed with this value.